A chat that ran on `eu.anthropic.claude-opus-5` can end up outside the `eu.anthropic.` region once an administrator stops listing that model. Claude Desktop on third-party (3P), from version 20.10192.0, favors a replacement whose ID shares the region or route parts of the model that left. IDs that share those parts with the list's first entry, the default model, are allowed too, and a `global.anthropic.` model can be replaced by any listed ID. These rules govern what happens when a model leaves `inferenceModels`, the key that defines which models the picker offers.